Kwame maintains a note-taking tool for architecture firms. Today the tool sends an automated attendee into every client call to capture the conversation, and he would like to stop running those extra attendees while still receiving the sound and picture.

Zoom Realtime Media Streams (RTMS) removes the need for them. The `zoom-rtms` skill in the partner-built Zoom plugin for Claude describes RTMS as a data pipeline that gives an app access to live media "without participant bots", meaning automated clients that join a meeting. Instead of having such clients join, the app collects media data directly from Zoom's infrastructure. The connection uses a WebSocket-based protocol with open standards, and no meeting bot is required to capture the media plane. Kwame's tool would receive the stream on his own backend rather than through an attendee in the call.